**`'timeout'` versus `'transporter'` in PHP `requestOptions:`**

`'timeout'` and `'transporter'` are both keys of `requestOptions:` in the Claude API PHP SDK, but only one of them leads to an enforced limit. The SDK doesn't enforce `'timeout'`, so by itself that key changes nothing. `'transporter'` supplies the HTTP client, and a timeout configured on that client, in seconds, is the real one.

```php
use Anthropic\Client;
use GuzzleHttp\Client as GuzzleClient;

$client = new Client(requestOptions: [
    'transporter' => new GuzzleClient(['timeout' => 5.0]),
]);
```